A contractor named Lena is writing a thin HTTP wrapper so that a publishing client can bring a paused Claude agent back into service. She wants to know which headers the wrapper should let callers set, and what values to start from.

The call she is wrapping is Unpause Deployment (`POST /v1/deployments/{deployment_id}/unpause`), a beta Claude API endpoint for Managed Agents deployments, which are configured instances of an agent. Apart from authentication, it accepts three headers, each marked optional:

- `anthropic-version`, a string
- `anthropic-beta`, an array of `AnthropicBeta` values
- `anthropic-workspace-id`, a string

Anthropic's example requests for the Claude API, Claude Platform on AWS and Google Cloud (Anthropic managed) all send the first two with these values, so Lena uses them as defaults:

```bash
-H 'anthropic-version: 2026-10-21' \
-H 'anthropic-beta: managed-agents-2026-04-01'
```

Only the AWS example also sends `anthropic-workspace-id` as a header.